A user profile link joins a Claude Platform user profile, a platform's record for one end customer, to that customer's Anthropic organization. It approves nothing. Whatever programs the organization is approved for then cover requests that include the profile's ID. Cyber Verification Program access levels work differently: the end customer switches them on separately for each linked profile, on the program's page in the Verification Portal, and a level applies only where Anthropic allows it for the platform.